Some sessions that ran on users' machines will be missing from Anthropic's Compliance API because of settings rather than errors. If the session came from a product that is neither Cowork nor Claude Code, check whether the organization has HIPAA readiness enabled, since that combination is excluded. Separately, check how the session's data is retained: the API omits every local session that is under zero data retention.